# Version reference: plugin marketplaces in Claude Desktop on 3P

Claude Desktop on 3P reads plugin marketplaces, which are `marketplace.json` catalogs hosted in git or over HTTPS. In an HTTPS marketplace, each plugin is packaged as a zip archive with the plugin and its `.claude-plugin/plugin.json` at the root, and the catalog lists it by `url` and a 64-character hex `sha256`. Three version boundaries matter when devices run different releases.

**19.39161.0: failed archives.** The app verifies `sha256` before it unpacks an archive. From this version on, a download failure or digest mismatch affects that archive alone: it isn't installed, the marketplace's remaining plugins stay available, and any earlier version already on the device stays in place. On older releases, one bad archive means that nothing from the fetch is installed, and the app tries again at the next sync.

**20.10192.0: symbolic links.** Archives should hold real files, not links. This version and later ones turn a link into a copy of its target, provided the target is inside the same archive. Older releases produce a text file whose only content is the target's path.

**20.12914.0: Git on the device.** Earlier releases need git for a git-hosted marketplace (Git for Windows, the Xcode Command Line Tools on macOS, the `git` package on Linux). They also need it when an HTTPS marketplace points a plugin's `source` at a git repository. From this version on, Git is still required for entries with `credentialKind` set to `"userGit"` and for marketplaces that users add in **Code**.

A git `source` in an HTTPS marketplace is cloned without a credential, needs its host allowed by the perimeter firewall, and installs automatically only with a full commit SHA in `sha`.